**IFTTT for Claude: how many tools, and what are they called?**

Fourteen. The IFTTT listing in the Claude marketplace gives these tool names, in this order:

```
get_user_info
get_services
search_services
get_triggers
get_actions
get_queries
run_action
run_query
search_applets
get_applet
create_applet
enable_applet
connect_service
geocode
```

These are the tools that come with connecting IFTTT to Claude. IFTTT's listing describes the integration as a way for Claude to run actions, query data, and manage your automations across 1,000+ services.